**I wrote a security-check skill. Do I have to register it somewhere before I can trigger it with a slash from the Agent SDK, or does only Claude get to decide when it runs?**

No registration is needed. In a Claude Agent SDK session, the name of a user-invocable skill joins the available commands automatically once the skill is discovered. Sending `/security-check` at the start of your prompt then works exactly like running a built-in command. By default any skill can be invoked from both sides: you can dispatch it by name, and Claude can choose to use it when it fits the request. If you want only one of those paths, you can restrict either through the frontmatter of the skill's `SKILL.md` file.